`SandboxContainer`, defined in `src/container.ts` of the claude-quickstarts Cloudflare Containers demo, is a Durable Object keyed by session ID. It owns one container and that container's lifetime. It streams the session's status to renew Cloudflare's `sleepAfter`, which stops Cloudflare from reclaiming the VM under a live `ant beta:worker run`. The idle policy is a separate job owned by the `ant` CLI: `--max-idle 60s` counts from `session.status_idle` with `stop_reason: end_turn`, and any other event resets the clock.